# Decision guide: can Claude read this plugin's files in a Claude Desktop Code session?

A skill can direct Claude to reference files in its plugin's install folder. `allowedWorkspaceFolders` lists the roots that confine Claude's file tools, and the install folder may be outside them. Claude's Read, Grep, and Glob tools can still read it for certain plugins, while Write and Edit are refused there. Work through these questions to see whether a plugin qualifies.

**1. Does the session run over SSH?** Then the plugins that Claude Desktop copies to the host are readable.

**2. Is it a local session with `disableSideloadFlags` unset or `false`?** Three groups are readable:

* plugins and skills that Claude Desktop delivers
* plugins that users install from marketplaces
* plugins that the device's Claude Code managed settings turn on

**3. Is it a local session with `disableSideloadFlags` set to `true`?** Two groups are readable:

* plugins that the device's Claude Code managed settings set to `true` under `enabledPlugins`
* plugins that users install from marketplaces, except marketplaces in `allowedPluginMarketplaces` and marketplaces added from a local folder or file

**4. Is Claude Desktop new enough?** Some plugins need a minimum version before these reads work.

| How the plugin got there | Minimum Claude Desktop version |
| --- | --- |
| Turned on by a Claude Code managed-settings file | 4.23118.0 |
| Turned on by a macOS configuration profile for Claude Code or an `HKLM` registry policy | 5.1231.0 |
| Installed by a user from a marketplace, where `disableSideloadFlags` is `true` | 7.37095.0 |

As an example, a plugin that a user installed from a marketplace added from a local folder doesn't qualify through that installation when `disableSideloadFlags` is `true`, whatever the version.